**A teammate removed a Slack channel from Claude Tag, and it had three Bundles on it. No detach events showed up. Are those Bundles still attached?**

They were detached along with the removal. Removing a channel also detaches its Bundles, but the Activity Feed doesn't write an event for each one, which explains the missing `ccr_agent_proxy_profile_unbound` entries (the usual "Bundle detached" event).

What you will see is `ccr_agent_deleted`, the event for a removed channel or workspace. Treat it as detaching all of that channel's Bundles, so in your case one event stands for the removal plus all three detachments. The Claude Tag API itself is in beta and limited to Claude Enterprise organizations.